**A budget increase takes us a few days to approve. Will the paused workflow wait safely until then?**

Not necessarily. Every workflow run in Claude Managed Agents (beta), the background execution of a program the agent wrote, has a lifetime limit, and the agent can set it when starting the run. That lifetime keeps passing during a pause, and time spent waiting on your client counts toward it as well. If the limit arrives before your approval does, the run ends even though it was paused the whole time.

You'd see `workflow_run.status_ended` with an `error` result of type `timeout_error`:

```json
{"type": "error", "error": {"type": "timeout_error", "message": "..."}}
```